Neither a request field nor a tool argument can name a user, merchant or operator in the anthropics/commerce-agents reference agents, because identity is held on the server. After the session begins, an unguessable session id is all that a request carries, and routes look up the authenticated principal bound to it in the session record. For MCP, the reference servers get the principal from their environment, and a production server gets it from its request. The binding and lookup are in `examples/demo_common/sessions.py`, as `SessionStore.start` and `session_dependency`.